**Managed session as the back end of a chat app**

The managed session is the server-side half of each chat-framework quickstart that Anthropic publishes for Claude Managed Agents (beta). A session is a running agent instance within an environment, and in these apps it has four duties: running the agent loop, holding the transcript, executing tools in a sandbox, and streaming events. The other half is the framework, whether Vercel's Chat SDK, assistant-ui, or CopilotKit, which draws the chat surface and renders the events that the session streams.